**`tools.custom.name`**

`tools.custom.name` is the unique name of a custom tool in the Anthropic Terraform provider's `anthropic_beta_bedrock_agent` resource, which represents a Managed Agents agent on Amazon Bedrock. It is an optional string of 1-128 characters. The allowed characters are letters, digits, underscores and hyphens, so a value such as `lookup_order-2` fits the rule.

```terraform
tools = [{ custom = { name = "lookup_order-2" } }]
```